After every edit to a restaurant's record, a menu-translation service fires a second request just to learn whether Anthropic has limited that restaurant. The developer wonders if the extra call is needed.

It isn't. On Claude Platform, each user profile (the `uprof_` record created for an end customer) carries two enforcement fields in create, retrieve, update, and list responses alike. `enforcement_status` is a one-value summary, and `enforcement_actions` lists the restrictions or bans that are open. The response to `POST /v1/user_profiles/{id}` therefore already holds both fields, and the service can read them from there.

The developer should note one exception before the company's planned move to Claude Platform on AWS. On that platform, the enforcement fields don't always report actions, so an empty list there can't be taken as proof that no action exists.